# How Claude Tag usage is funded and capped

Claude Tag is Claude working in a team's Slack channels, available to Claude organizations on Team and Enterprise plans. Two things govern what it costs: the organization's usage balance and a monthly spend limit.

**The balance.** Work that Claude does in channels draws from the organization's usage balance, not from individual seats. The setup page at `claude.ai/admin-settings/claude-tag` can include a **Buy usage credits** step that adds to this balance. That step appears only when three conditions all hold: the organization is on a Team or self-serve Enterprise plan, it pays by card in US dollars, and it has no usage credits. The Owner running setup types an amount and clicks **Buy now**, which charges the saved payment method. Clicking **Skip** is allowed, but credits should then be bought at `claude.ai/admin-settings/usage` before anyone starts tagging Claude.

**The limit.** The monthly spend limit caps how much of that balance Claude Tag can use each month. It doesn't cap one-to-one direct messages from members who have connected a Claude account, because those run on the member's own claude.ai account.

**Where the limit is set.** The answer depends on the path setup took.

| Setup path | Where to set the limit |
| :- | :- |
| **Buy usage credits** step was not included | On the launch step |
| **Buy usage credits** step was included | After launch, at `claude.ai/admin-settings/usage/claude-tag`, because the launch step has no picker |

The picker offers `$500`, `$1,000`, `$2,500`, `$5,000`, **Unlimited**, and **Custom**, which accepts a US-dollar amount up to `$1,000,000`. It preselects `$2,500` unless the organization already has a Claude Tag spend limit.